**Q: Why is the MCP Progressive Disclosure group backing several ways to organize tools at once? Wouldn't one standard be simpler?**

There are two reasons. Many mechanisms for organizing Model Context Protocol primitives are still emerging, so it may be too early to name one of them the canonical pattern. Meanwhile, different servers are building similar features independently, and because nothing is standardized, clients are limited in how effectively they can use those features. The MCP Progressive Disclosure Working Group responds by supporting reference extensions for a range of strategies, with grouping, tool-search and code-mode given as examples. Those three are illustrations, not a complete list, and none of them has been selected over the others.